The Admin API is affected when an organization turns off Anthropic's Compliance API. While the Compliance API is off, keys can't use the `read:compliance_org_data` scope to read three kinds of data through the Admin API: plugins, connectors, and connector requests. The loss is temporary. After the **Compliance API** toggle is switched on again, keys can read plugins, connectors, and connector requests once more.